**Q: Users of my Claude app never get a chat box. They just upload meeting transcripts and paste links. Is there any way they could still slip instructions to the model?**

Yes. Files, transcripts, and web pages can all contain hidden instructions, a risk known as indirect prompt injection. Removing the chat box leaves those channels open, because Claude still reads the uploaded or fetched material.

For an offering meant to be non-promptable, take two steps. Apply Anthropic's guidance on indirect prompt injection, and give Claude access to nothing beyond the tools and data that the task requires. A transcript summarizer, for example, should be connected to what summarizing needs and no more. Both steps belong to the guardrails that limit instructions.